**Q: Our Python agent runs in CI. Can we pick which settings locations it reads from disk rather than taking everything?**

Yes, with `setting_sources`, an option added in Claude Agent SDK for Python 0.1.0. It lists the filesystem settings locations to load, chosen from `["user", "project", "local"]`. It was introduced to improve isolation for CI/CD, testing and production deployments. To load only the project location:

```python
from claude_agent_sdk import ClaudeAgentOptions

options = ClaudeAgentOptions(setting_sources=["project"])
```

The default depends on the version. From 0.1.0 until 0.1.53, filesystem settings were not loaded automatically. Since 0.1.53, they load unless you opt out, and on 0.1.60 or later `setting_sources=[]` is the way to opt out.